**Q: Startup log says the event read limit is 512 MiB. Self-hosted Claude Managed Agents, stock Docker Compose stack. Why that number?**

That is the value for a container with no memory limit, which is how `cma-server` runs by default on Docker Compose. The event read limit (`limits.max_event_read_bytes`) is the most bytes of one thread's events that the server reads into memory, and its default of `0` bases it on the container's memory limit.

To raise it, start in `docker-compose.yml` and give the `cma-server` service a memory limit of 6 GiB or more. At 6 GiB the read limit is 1 GiB. Then, once sessions are idle and their sandboxes have stopped, recreate the container with `docker compose up -d --force-recreate cma-server`, in a terminal with no `ANTHROPIC_`, `CMA_`, `SSL_CERT_`, or proxy variables set.